**Your sleep helper needs a new name**

An agent has long used a developer-written helper that sleeps for a few seconds, registered under the name `wait`. Now the team wants slow tools to deliver their results later, through async tools on a supporting Claude model. The helper has to be renamed, for example to `sleep_briefly`. It doesn't count as the tool that the Claude API expects, and one `tools` array can't list it next to that tool, which is the wait tool of type `wait_20261101`.